**Q: When is `between_tools` the wrong pick on Claude Sonnet 5.5? I'd like a short list before I commit.**

Two situations call for adaptive thinking instead of `thinking: {"type": "between_tools"}`, the setting that removes up-front thinking.

1. **Effort changes from turn to turn.** Under `between_tools`, effort is fixed for the conversation. A per-message `output_config.effort` that differs from the level in effect returns a 400 error. Per-message effort, which is in beta, needs adaptive thinking.
2. **The task needs reasoning and the request has no tools.** Claude Sonnet 5.5 then answers under `between_tools` without thinking first, and accuracy is lower on tasks that take a few steps of working out.